Identical JSON payloads are the reason a Model Context Protocol (MCP) client or server built against inline payload definitions stays compliant once those payloads become standalone schemas. Consider a server that handles `tools/call` requests correctly under the older specification structure, where the method definition spelled out its parameters in full. Under the decoupled structure, where the method only refers to a named parameter schema, that server receives the same JSON and needs no modification. This carry-over of compliance is part of SEP-1319, the MCP proposal created on 2025-08-08, and it presumes compliance with the old structure.